# Questions and Answers: Where RAINN Draws the Line on AI

RAINN (the Rape, Abuse & Incest National Network) uses Claude across its operations while keeping crisis support itself fully human. These answers reflect what CTO William Bondurant told Anthropic in an interview.

**Does a survivor who contacts RAINN reach an AI first?**
No. Bondurant said AI is not going in front of the survivor, and "We're not putting a bot up to triage people." He defined the mission as putting a survivor in contact with a trained human, with everything Claude does at RAINN happening on the way to that connection and not in place of it.

**Will AI take over from victim services staff?**
Bondurant said RAINN is not going to replace its victim services staff with AI. The intended use is to automate and get a human being to a human being "quicker, faster, and better."

**Why is that line so firm?**
He pointed to the hotline, which he said has been around for 32 years. What has made it work, in his account, is that someone who finds the courage to call reaches a trained person who knows what they're doing.

**Which stakeholder concerns does he accept?**
Two, and he called both very real. One comes from headlines about layoffs or replacing people. The other is the documented danger of substituting AI for humans in crisis intervention. He addresses them by framing AI as automation, not replacement: "The tech does more so the mission can have more human connection, not less."

**Does he give the same message to other nonprofits?**
Yes. He advised leaders that treating AI internally as just a way to cut headcount will lose their team, and that they should approach it as automation that lets people do more of the work they're trained for.